Two Claude API requests that leave effort unset can still run at different levels if they go to different models. Claude Haiku 5.5, Claude Sonnet 5.6 and Claude Opus 5.6 fall back to `medium`, whereas Claude Fable 5.2 and the legacy Claude Opus 5 fall back to `high`. Some Claude models have no such fallback value, and those models don't support the setting. The setting in question is the effort parameter, which steers adaptive thinking, and each model's fallback is its default effort.